**`crossSessionInbound` values**

`crossSessionInbound` is a Claude Code setting with exactly three permitted values: `"accept"`, `"hold"` and `"refuse"`. Anything outside that list produces a configuration warning that reads `"crossSessionInbound" must be one of "accept", "hold", "refuse"`. To correct the setting, replace the value with one of the three strings, for example:

```json
"crossSessionInbound": "hold"
```